Opus 4.5 marked the point, according to Anthropic's October 22, 2026 article on folding subagents, at which models became capable of managing far more in a single loop than most teams expected. The article notes that thinking cannot be turned off on Opus 5.5 and Fable 5.1, and that recent models increasingly narrate their progress and check their work, making some harness elements redundant. Anthropic adds that a simpler loop is easier to move to the next model. In migrations it helped customers with, rigid multi-agent structures were often what stopped the new model from doing more of the work.